"Block dangerous commands", "implement prompt-based hooks", "add a PreToolUse hook" and "create a hook" are trigger phrases for a skill in Anthropic's plugin-dev toolkit for Claude Code plugins. That skill supplies the utility scripts `hook-linter.sh`, `test-hook.sh` and `validate-hook-schema.sh`. It also contains reference docs on patterns, migration and advanced techniques, the example hook scripts load-context, validate-bash and validate-write, and a core SKILL.md. Its name is hook-development.